A math tutoring app on Claude Fable 5.2 wants light thinking for small talk and deep thinking for hard proofs within one long session. The developer's workaround edits `output_config.effort` from one request to the next, and he wants to stop losing prompt cache hits when he does so.

Per-message effort fits this need. Effort is the parameter that controls how deeply Claude Fable 5.2 thinks. With per-message effort, the change travels inside the conversation as a `role: "system"` message, which lets effort change partway through without losing prompt cache hits.

The developer should stop changing `output_config.effort` between requests and send a per-message effort `role: "system"` message at the point where a different level is wanted. Per-message effort is in beta and works only where the platform supports it, so he should confirm availability on the platform that serves the app before relying on it.